`claude_project_tag_key_created` is logged in the Claude Compliance API feed (`GET /v1/compliance/activities`) when a tag key for Claude projects is created; a cost code is one example of such a key. A related type, `claude_project_tag_key_values_updated`, follows the list of values that a tag key accepts. It is recorded when values are added to that list, put back on it, or archived from it.